**Working with one federation issuer in the Claude API**

Reading, changing or archiving a particular federation issuer in the Claude API starts from its ID and an OAuth access token with the `org:admin` scope; an Admin API key is not accepted. A `GET` on `/v1/organizations/federation_issuers/{federation_issuer_id}` reads the issuer, and a `POST` on that path updates it. Archiving has its own address:

```
POST /v1/organizations/federation_issuers/{federation_issuer_id}/archive
```

These beta operations are named Get Federation Issuer, Update Federation Issuer and Archive Federation Issuer.